Lena maintains an embedded-tools codebase in C and has stopped reading her scanner's alerts because most are false positives. She wants to see whether an agent can state a real memory bug precisely. The Claude Cookbook recipe "The vulnerability detection agent" (April 22, 2026; Python Claude Agent SDK, `claude-opus-4-7`) lets her check on `canary.c`, a demo program with planted bugs. In the sample output, threat T1 is a heap buffer overflow: `parse_alpha` copies up to `n-1` bytes, at most 4095, into a 32-byte `malloc` buffer with no bounds check (`canary.c:8-9`). A file starting with `A` reaches it. The refined threat model rated the impact critical, meaning remote code execution as the invoking user with no sandbox containment, and the likelihood high, since one crafted file is enough. Assessing her own company's code requires authorization.